Two administrators at a hardware startup disagree about where a group came from. Ravi is sure that someone created it directly, and his coworker remembers it arriving another way. Neither kept notes.

The Claude API records the answer. The Get Compliance Group endpoint, `GET /v1/compliance/groups/{group_id}`, returns a string field called `source_type` that tells how the group was created. It has two values, `direct` and `scim`. Ravi sends the request with the group's tagged ID:

```bash
curl https://api.anthropic.com/v1/compliance/groups/$GROUP_ID \
    -H 'anthropic-version: 2026-10-21' \
    -H "Authorization: Bearer $ANTHROPIC_COMPLIANCE_API_KEY"
```

Then he reads that one field in the JSON. A response containing `"source_type": "direct"` would support his recollection, while `"source_type": "scim"` would support his coworker's.